# Case Notes: What Genspark's Users Asked For and What Genspark Is Building Next

These notes draw on Anthropic's customer story about Genspark, an AI workspace built around a Claude-driven system called the Super Agent.

**Case 1, credit cards.** One paying user spent a week on a traditional search engine weighing credit cards against a long list of personal criteria. The user then gave the question to Genspark's asynchronous agent, which worked in the background, and got the same conclusion in 15 minutes.

**Case 2, pitch decks.** A real estate analyst in New York turned out investor pitch decks in hours, where the work once took weeks of multi-person research. The analyst began winning contracts away from larger firms.

**Case 3, market analysis.** CEOs in the Japanese seafood industry used Genspark to analyze domestic demand and to source new leads.

**Case 4, a resignation.** A customer who found his job too uncomfortable to quit in person used Genspark's agent to resign.

The last three cases were uses that nobody at Genspark had planned for.

**A pattern in user behavior.** Co-founder and CTO Kay Zhu noted that users ask harder questions as a system handles more. He said that this is why search satisfaction in the field has stayed around 80% for a decade despite better underlying systems. Genspark saw the same pattern before it built the Super Agent.

**Next steps.** Zhu's expectations for model capability in 2026 shape what Genspark is building next. He foresees three directions:

1. Effectively infinite context, built through scaffolding around the model.
2. Long-horizon agents that can run for hours or days on complex tasks instead of minutes.
3. Orchestration models capable of driving fleets of sub-agents in parallel.

At the time of the story, Genspark had internal experiments running against each.